**The 10k-word threshold for skill references**

More than 10k words is the size at which a file in a Claude skill's `references/` directory counts as large under the skill-creator guide, which the plugin-dev plugin for Claude Code preserves. That directory holds documentation such as database schemas or API specifications. Past the threshold, the guide recommends one addition to the skill's main file, SKILL.md: grep search patterns for those reference files.